The Builder stage at Code with Claude: Extended Tokyo (11 June 2026) was billed as a track of working demos, real code and the techniques behind each. Anthropic introduced it with the claim "You don't need a CS degree or an engineering team to ship real software anymore," adding "You need a problem you understand and the will to solve it." CS here stands for computer science.